Out of the box, commands in the `ant` CLI for the Claude API that specify no profile (stored sign-in) run under `default`, and so does a bare `ant auth login`. They follow the active profile, which changes as a side effect of any sign-in that names a profile. You can supply the name in two places: the `ANTHROPIC_PROFILE` environment variable, or a flag that also creates the profile if it doesn't exist yet. That flag is `--profile`.

```bash
ant auth login --profile work
# A later sign-in with no name now uses "work":
ant auth login
```